**Comparing the tool groups of the TomTom Maps MCP Server**

The tools of the TomTom Maps MCP Server, offered as the TomTom Maps plugin in the Claude marketplace, can be sorted by name into four groups of different sizes.

| Group | Count | Tools |
|---|---|---|
| Geocoding | 2 | `tomtom-geocode`, `tomtom-reverse-geocode` |
| Search | 7 | `tomtom-fuzzy-search`, `tomtom-poi-search`, `tomtom-nearby`, `tomtom-poi-categories`, `tomtom-area-search`, `tomtom-ev-search`, `tomtom-search-along-route` |
| Routing and traffic | 4 | `tomtom-routing`, `tomtom-reachable-range`, `tomtom-ev-routing`, `tomtom-traffic` |
| Maps and visualization | 2 | `tomtom-dynamic-map`, `tomtom-data-viz` |

Search is the largest group, with seven tools. Two of its names contain "poi," the usual abbreviation for point of interest, and one of them, `tomtom-nearby`, has neither "poi" nor "search" in its name.

Geocoding is a pair. As general terms, geocoding converts an address into coordinates and reverse geocoding goes from coordinates back to an address, and the server has one tool named for each direction.

Routing and traffic come second in size with four tools, while maps and visualization tie with geocoding at two.

Some names cross the group lines. The abbreviation "ev," commonly used for electric vehicle, occurs once among the search tools (`tomtom-ev-search`) and once among the routing tools (`tomtom-ev-routing`). Likewise, `tomtom-search-along-route` is a search tool whose name refers to a route.